The message for `cmek_operation_unsupported`, a `400` Bundle error in the Claude Tag API (beta, Claude Enterprise organizations only), takes one of two forms. Braces mark the part that varies.

```text
{field}: entries cannot be added through this API for an organization that uses customer-managed encryption keys
```

```text
this API stores no {credential or domain} for an organization that uses customer-managed encryption keys
```

The related code `cmek_not_ruled_out` has the same pair of messages, with "may use" where these say "uses".